`ghe_configuration_id` and `repository_ghe_configuration_id` are optional, nullable numbers on the `claude_code_approvals_org_policy_updated` activity in the Claude Compliance API feed (`GET /v1/compliance/activities`), which logs an admin's change to the Claude Approvals policy setting for one GitHub organization. `ghe_configuration_id` is the ID of the GitHub Enterprise Server configuration that the GitHub organization is on, and it is null for github.com. `repository_ghe_configuration_id` is the ID of the GitHub Enterprise Server configuration that the policy repository is on. It is null for github.com and also where `github_repository_id`, the ID of the repository holding the policy, is null.